A rejected or missing git credential has different outcomes in a Claude Code self-hosted environment (public beta, Team and Enterprise plans), depending on the repository's role in the session. For a repository the session only reads from, the runner can in some cases skip it. For the repository that receives the session's pushed results, the runner makes a few retries and then fails the step known as repository preparation.